A logistics firm is porting a shipment tracker from a Python prototype to a Go service, while a sister team maintains a PHP storefront. The prototype controls whether Claude must call a tool using this argument:

```python
tool_choice={"type": "tool", "name": "get_weather"}
```

The Go developer searches the SDK for that exact spelling and doesn't find it.

The setting exists under a different name. The Claude API parameter `tool_choice`, written that way in the Python SDK, is `ToolChoice` in the Go SDK and the C# SDK. In the PHP SDK and the Java SDK it is `toolChoice`, with a lowercase first letter. The Go service therefore uses `ToolChoice` and the storefront uses `toolChoice`. Under every spelling the parameter has four options: `auto`, `any`, `tool` and `none`. Forcing a call with `any` or `tool` needs a model that accepts it, such as Claude Opus 5.